**Q: My TypeScript Agent SDK app draws plan usage bars from the `/usage` data. I was going to sort the bars myself, rename a few, and treat an empty list like a missing one. Any problem with that?**

A: Both plans cause trouble. In `SDKUsageReport`, the experimental structured `/usage` report exported from Agent SDK v0.3.273, `rate_limits.limits` holds usage rows exactly as the server sent them. The server decides which meters apply, along with their scope, labels, severity and order, so render the rows verbatim instead of re-sorting or relabeling them.

An empty list and a missing one also mean different things. An empty array says the server reported no meters. A `null` value says Claude Code has no rows to report. Give those two cases separate handling if your interface explains why no bars appear.